# Worked example: a release-planning assistant on Claude Sonnet 5.6

A team builds an assistant on the Claude API that drafts release plans, using Claude Sonnet 5.6. Their first prompt reads:

```text
Plan the move of our billing service to the new database. How long will it take?
```

A prompt like this tends to get an estimate that assumes Claude Sonnet 5.6 is the one doing the job, and the plan might omit timelines and waiting periods such as a staged rollout. The estimate draws on a short note that the API inserts into the system prompt, which tells the model roughly how fast it writes. The note is present even though the team sent no system prompt, and they can't switch it off through any request parameter. They pay nothing for its text, although it does occupy part of the context window and counts against a task budget if one is set. Claude Sonnet 5.6 might also bring up its speed or echo the note in a reply.

The team rewrites the prompt to ask for a timeline and name the workers:

```text
Plan the move of our billing service to the new database.
Two of our engineers will do the work. Give a timeline, and include
the waiting periods for the rollout.
```

Next, they want the interface to show activity while the model thinks. They choose `display: "titles"`, which lets Claude Sonnet 5.6 stream thinking titles: brief labels describing its current work. The team accepts two conditions. Titles stand in for the thinking summary, so no summary arrives alongside them, and the option is a beta feature on Claude 4 and later models.